**`POST /v1/memory_stores`**

`POST /v1/memory_stores` is the Claude API endpoint that creates a memory store, a named container for agent memories that can be attached to a Managed Agents session. The endpoint is in beta, so every request has to opt in through the `anthropic-beta` header. Either of two values is accepted there: `agent-memory-2026-07-22` or `managed-agents-2026-04-01`. One of them must be present.

```bash
-H 'anthropic-beta: agent-memory-2026-07-22'
```